Some agents configured on self-hosted Claude Managed Agents 0.20.0 would be unable to get a new session after an older release is redeployed, because the older server can't start sessions for them. The fix belongs before the swap, during the time that 0.20.0 is still up. Go through the agents, find each one with a session advisor attached, and take the advisor off.